**Reviewing auto-join patterns in Claude Tag**

An auto-join channel pattern is an admin-set pattern that causes Claude to join a public Slack channel whose name matches it. The patterns are found in Claude Tag settings on the **Advanced** tab of the workspace's page or of the **Slack** page. If a pattern brought Claude into a channel unexpectedly, an admin reviews the patterns there. Such a join appears in Slack's audit log under the Claude app with no inviter, which is normal and not a sign of misconfiguration.